A regression suite for a chip design takes close to three hours when an agent triages every failing test. The verification engineer running it on self-hosted Claude Managed Agents notices that the environment seems to be replaced along the way, and she goes looking for a timeout to raise.

She will not find one. On Kubernetes and Docker Compose, a sandbox, the environment where the agent runs commands and keeps files, stops after about 1 hour. It stops even when a turn is still in progress, and no setting changes the limit. The Docker Compose variable `CMA_SANDBOX_MAX_IDLE` is unrelated: it governs how long a sandbox runs after a turn.

The turn itself is not cut off, because it continues in a new sandbox. Her job is to design the triage so that it tolerates a replacement roughly every hour.